An agent with three skills ends up with one if an update lists only one. Claude Managed Agents does not merge the list a caller sends with the list it has stored; the new list overwrites the old in full. Emptying a list on purpose takes `[]` or `null`, as in this body, which strips all tools:

```json
{"tools": []}
```

The same wholesale replacement governs all three array fields, `tools`, `mcp_servers` and `skills`, on the agent update call `POST /v1/agents/{id}`.